An engineer at an events agency has thousands of Zoom API calls to send and needs a cap on how many are in flight. For high-volume applications, the Zoom plugin's rate-limits reference (Anthropic's knowledge-work-plugins repository) gives a JavaScript class, `RateLimitedQueue`. Its constructor defaults to `maxConcurrent = 10` and `minDelayMs = 100`. Each request is submitted with `queue.add(() => fetch(...))`. At most `maxConcurrent` requests run at once, and when one finishes, the queue waits `minDelayMs` before taking the next.

```javascript
class RateLimitedQueue {
  constructor(maxConcurrent = 10, minDelayMs = 100) {
    this.queue = [];
    this.running = 0;
    this.maxConcurrent = maxConcurrent;
    this.minDelayMs = minDelayMs;
  }
  
  async add(requestFn) {
    return new Promise((resolve, reject) => {
      this.queue.push({ requestFn, resolve, reject });
      this.process();
    });
  }
  
  async process() {
    if (this.running >= this.maxConcurrent || this.queue.length === 0) {
      return;
    }
    
    const { requestFn, resolve, reject } = this.queue.shift();
    this.running++;
    
    try {
      const result = await requestFn();
      resolve(result);
    } catch (error) {
      reject(error);
    } finally {
      this.running--;
      await sleep(this.minDelayMs);
      this.process();
    }
  }
}

const queue = new RateLimitedQueue(10, 100);  // 10 concurrent, 100ms min delay

const results = await Promise.all([
  queue.add(() => fetch('/api/users/1')),
  queue.add(() => fetch('/api/users/2')),
]);
```